A Ralph Loop session, in which the Ralph Loop plugin re-feeds the same prompt to Claude, continues until one of two conditions is met. Either Claude outputs the completion promise, a piece of text set with `--completion-promise`, or the loop reaches the iteration limit, a number set with `--max-iterations`. Both options appear in this command:

```
/ralph-loop "your prompt here" --max-iterations 10 --completion-promise "DONE"
```

Here the loop keeps going until Claude outputs "DONE" or the limit of 10 iterations is reached.